Your own certificates, where you create the certificate authority (CA) for an MCP tunnel in Claude Enterprise, suit a deployment that can't be given a setup token. They also suit one that can't be given access to `api.anthropic.com`. An Owner or Primary Owner adds your CA in claude.ai, which removes the deployment's need for both the setup token and that access.